# Pairing session: rolling out a new system prompt mid-conversation

Two engineers maintain a support agent on the Claude API. It uses on-demand compaction (beta `compact-2026-09-04`), which replaces early messages with a signed `compaction` block, on a model with preserved thinking, where replayed `thinking` blocks are verified against earlier context.

**Ines:** I want to change `system` on live conversations. Will the block be rejected?

**Tomas:** No. Any model supporting the beta accepts it with any later `system` or `tools`. The risk is to the thinking in the turns kept after the block, and that is the only effect of such a change.

**Ines:** When does that thinking verify?

**Tomas:** The model must be able to read it, every compaction since it was produced must have run on a model with preserved thinking, and `system` and `tools` must match the compaction request. An unreferenced `defer_loading: true` tool is the one exception.

**Ines:** How do I ship the prompt without invalidating any thinking?

**Tomas:** Compact the whole conversation, keeping zero turns. Send the new `system` on the request after that.

**Ines:** Our shared request builder attaches `context_management` everywhere.

**Tomas:** Strip it from the compaction request. `compaction` and `context_management` must never share a request.

**Ines:** Can we catch an accidental change?

**Tomas:** Include the compaction request in the capture you give `prefix_diff.py`, the script that compares recorded requests. It checks that request's `system` and `tools` against the conversation's, compares them with those of the request that adopts the block, and checks that the messages we dropped are the ones the compaction request carried.